"Ability to see GitHub Action CI results" is the first item under "Path to 1.0" in the roadmap for the Claude Code GitHub Action, and it appears struck through. CI means continuous integration, the automated checks run on code changes. According to the roadmap, this ability would enable Claude to look at CI failures and make updates to pull requests (PRs) to fix test failures, lint errors, and the like.